A secondary school geography teacher has added the IHME GBD connector to Claude and is staring at an empty message box, unsure what a sensible first question looks like. The connector's marketplace listing offers four examples for exploring the Global Burden of Disease (GBD) study from the Institute for Health Metrics and Evaluation:

- "What are the top causes of death in Nigeria?"
- "How has life expectancy in China changed over time?"
- "Which risk factors drive the most cardiovascular disease in Latin America?"
- "Compare child mortality across India's states."

The four differ in shape: a ranking for one country, a trend across time, risk factors for a region, and a comparison among states within a country. The teacher can copy one as written or adapt it to the places in his lesson.